`client.beta.sessions.create` in the Python SDK can override the model and clear the system prompt for one Claude Managed Agents session (beta). The call below selects `claude-sonnet-5-6` and passes `None` for `system`. The response's `agent` is the resolved snapshot, so both values can be read back from it.

```python
override_session = client.beta.sessions.create(
    agent={
        "type": "agent_with_overrides",
        "id": agent.id,
        "model": {"id": "claude-sonnet-5-6"},
        "system": None,
    },
    environment_id=environment.id,
)
print(override_session.agent.model.id)
print(override_session.agent.system)
```